Priya maintains an internal dashboard that lists her team's vaults on Claude Platform. She updates it by hand whenever a colleague mentions adding or removing one, and it is usually out of date.

The Claude API's webhooks, which are in beta, report these lifecycle changes. Each payload is a `BetaWebhookEvent`, and its `data.type` says what happened: `vault.created`, `vault.archived` or `vault.deleted`. All three carry `vault_id`, the ID of the vault that triggered the event, along with `organization_id`, `workspace_id` and `id`.

```json
{
  "type": "event",
  "id": "<event ID>",
  "created_at": "<RFC 3339 timestamp>",
  "data": {
    "type": "vault.archived",
    "organization_id": "<organization ID>",
    "vault_id": "<vault ID>",
    "workspace_id": "<workspace ID>",
    "id": "<vault ID>"
  }
}
```

Her handler should key dashboard rows on `data.vault_id`, because `data.id` is deprecated. The outer `id` is a different value: the unique event identifier, meant for idempotency.